**Should I sign requests with AWS credentials or use a key for Claude Platform on AWS? And does the choice change my endpoint?**

The endpoint stays the same. Claude Platform on AWS has two authentication methods, and both use the same base URL and request format.

The primary method is AWS IAM with Signature Version 4 (SigV4) request signing. It is the enterprise-native path, and it integrates with your existing AWS IAM policies, roles and auditing.

API key authentication is the alternative, meant for simpler integration paths such as local development and scripts. Those keys are generated in the AWS Console.

A service already running under an IAM role fits SigV4, while a quick script on your laptop is a typical case for an API key.